**I use SSH sessions in the desktop app and a marketplace plugin for Claude Code is out of date. I figure I only need to update it on the remote box, right?**

Check both machines, because the plugin can be on either. For a marketplace plugin that isn't on your claude.ai account, open one terminal in the session's folder on the SSH host and another on your own computer. Install Claude Code on whichever machine lacks a `claude` command.

Run `claude plugin list` in each terminal. Wherever the list shows the plugin, update it once per scope:

```shell
claude plugin update formatter@my-marketplace --scope project
```

A terminal whose list doesn't show the plugin needs no update. Afterward, start a new desktop app session to load the new version.